**Q: Speed is nice, but I care more about defects. Did code quality hold up at Adalat AI after it adopted Claude Code?**

Anthropic's case study reports that quality improved. At Adalat AI, an Indian legal-tech nonprofit, Claude Code combined with test-driven development practices produced a more robust codebase with fewer issues reaching production. The case study credits the combination of the tool and those practices for that result. Fixing bugs also became faster: bug resolution dropped from half-day investigations to under two hours. Among the ways Adalat AI's core engineering team uses Claude Code are rapid bug resolution and an additional layer of code review.